Missing fiat prices are a typical reason a TRES Finance asset has no cost basis, so they get investigated without the user asking. The trigger is at least one uncosted asset that is neither spam nor virtual. Claude then queries HIGH severity financial issues for the `missing_fiat` type, fetches a historical price for each affected asset at its transaction's timestamp, and shows those prices. Applying them with a bulk fiat edit is offered to the user. These steps are set out in tres-cost-basis, a skill in the TRES Finance plugin for Claude Code.